# Release checklist for a Claude Haiku 5.5 service

Run through this list before deploying a service that was built on Claude Haiku 4.5 and now calls Claude Haiku 5.5 through an Anthropic SDK.

**Credentials**
- [ ] The API key comes from an environment variable. A key committed in code may be leaked, and the result is a 401.

**Model name**
- [ ] The model ID has been checked character by character. A misspelled ID yields a 404, and the cure is a valid one; `claude-opus-5-6`, the ID for Claude Opus 5.6, is an example of a valid ID.

**Both ends of `messages`**
- [ ] The opening message has role `user`. The Claude API returns a 400 when an `assistant` message comes first.
- [ ] The closing message is a user turn as well. An assistant prefill, meaning a final assistant turn, is a 400 on Claude Haiku 5.5, and structured outputs take over its job.

**Settings inherited from Claude Haiku 4.5**
- [ ] `budget_tokens` is gone, replaced by adaptive thinking and an effort level.
- [ ] Non-default sampling parameters have been removed. Claude Haiku 5.5 returns a 400 for these, just as it does for `budget_tokens`.

```json
{
  "thinking": {"type": "adaptive"},
  "output_config": {"effort": "medium"}
}
```

**Retries**
- [ ] Retry behavior is left to the SDK, which automatically repeats requests that fail with a 429 or 5xx, using exponential backoff. A service that needs something other than the default `max_retries=2` sets `max_retries`.
- [ ] The team knows the exception: a 429 caused by the monthly spend cap keeps failing on retry until access resumes.